Model inference in a Claude Code self-hosted environment (public beta, Team and Enterprise) uses the Anthropic API by default. A runner, the program that executes sessions in your network, can be configured to send model requests to Amazon Bedrock or Google Cloud's Agent Platform. Session content goes to Anthropic in both cases. On a runner configured for Bedrock or Agent Platform, server-managed settings and organization policies from claude.ai don't reach sessions.